An administrator who wants Claude Desktop on 3P to get its inference credentials from an AWS named profile has to tell the app which profile to use. For providers that support them, profile or helper-script credentials are preferred over the static token in `inferenceBedrockBearerToken`. The profile's name is entered as a string under "AWS profile name", which is the managed-configuration key `inferenceBedrockProfile`, supported from 1.2581.0 onward.